**Anthropic Python SDK 0.52.0 and 0.51.0**

Version 0.52.0 of the Anthropic Python SDK, released on 2025-05-22, added support for the Claude 4 models, the Files API, the code execution tool and the MCP connector, among other API features. It directly followed version 0.51.0, released on 2025-05-07, whose one listed feature was web search capabilities for the Claude API. The two releases came out fifteen days apart in May 2025.